**Keeping one conversation on track while side work happens**

A data engineer named Hana is redesigning a pipeline with Claude Code. Along the way, several unrelated jobs come up: looking through old scripts for a deprecated column name, and checking how three other modules load their configuration. She has been opening extra windows and pasting results back by hand so that the design discussion doesn't fill up with side work.

Subagents handle this in Claude Code. A subagent is a helper that Claude can delegate work to, so independent jobs happen in parallel while the main conversation stays focused. Delegation is one of the behaviors Claude Code offers without any setup on the user's part. It suits Hana's side jobs because they are independent of the redesign and of each other, and her main conversation can stay on the pipeline design.